`tier_basis` is a field that the `/ai-inventory` skill of the ai-governance-legal plugin has Claude write along with an AI system's risk tier. It is one sentence citing the EU AI Act article or Annex entry that matched, tagged `[verify against current AI Act text]`. The skill's example record for a resume screening tool shows the form:

```yaml
tier: high_risk
tier_basis: "Annex III(4)(a) — employment, recruitment selection [verify against current AI Act text]"
```